**On the request or on the agent?**

Giving Claude a function of your own raises two questions: where the definition lives and how calls to it show up. With Managed Agents, the definition lives on the agent, marked with `type` `"custom"`, and each call is delivered as an `agent.custom_tool_use` event. With the Messages API, the definition is part of the request, inside `tools`, and each call is a `tool_use` block in Claude's response.